# Decision guide: Claude Code says a plugin is already installed

Each Claude Code plugin is installed at a scope, such as user, project or local, or it arrives through managed settings. What a repeat install does depends on that scope and on which command you ran.

**You ran `/plugin install` in a session, and the plugin is at user scope or came from managed settings.** Claude Code refuses with `Plugin '<name>@<marketplace>' is already installed globally`. If you typed only the name, without `@<marketplace>`, the word `globally` is left out of the message. There is nothing to add, because the plugin is already available in every project. Open `/plugin` and go to **Installed** if what you really want is to:

* change its scope
* enable or disable it
* configure it

**The plugin is installed only at project or local scope.** That refusal doesn't appear. Claude Code lets you install the plugin at user scope as well, which is the route to take when you want it in your other projects.

**You ran `claude plugin install` in your shell, and the plugin is already at the target scope.** The command prints a different line and exits 0:

```text
Plugin "<name>@<marketplace>" is already installed (scope: user)
```

**The plugin is installed, but its cache directory is missing.** Run the same `claude plugin install` command in the shell. It downloads the plugin again.